**A subagent's tool call never got a result event. Is it still open?**

*My Python client for Claude Managed Agents only forgets a call when a result event arrives. Some subagent calls hang around in my pending list forever. What am I missing?*

When the server closes a subagent's call, the session stream can show nothing but the status of that subagent's thread. Anthropic's reference loop (beta sessions API, Python 3.11+, `anthropic` 2.19.0+) therefore removes every call whose `session_thread_id` matches the thread. It does so on `session.thread_status_terminated`, and on `session.thread_status_idle` unless `stop_reason.type` is `requires_action`.

```python
def drop_thread(thread_id: str) -> None:
    for call in list(calls.values()):
        if call.session_thread_id == thread_id:
            del calls[call.id]

match event.type:
    case "session.thread_status_idle":
        if event.stop_reason.type != "requires_action":
            drop_thread(event.session_thread_id)
    case "session.thread_status_terminated":
        drop_thread(event.session_thread_id)
```

`calls` maps call IDs to tool-use events.